Every Friday, an IT lead at a bike-sharing company types up a list of colleagues who signed off on security settings in the company's Claude organization and pastes it into the security team's alerting tool. Entries get missed, and the list is always days old.

Claude Platform records these sign-offs as Security posture activities in the Compliance API Activity Feed. A scheduled job can read them from the feed and deliver them as events to a security information and event management (SIEM) system, which replaces the manual list.

The job needs the Compliance API enabled and an organization that has these activities. It authenticates with a Compliance Access Key that covers the organization and carries either the `read:compliance_activities` scope or the `read:org_audit` scope. One of the two is enough.